Before sharing his plugin with other developers, Rashid reviews its scripts and finds a file location that points into his own home folder. The plugin-settings reference in the plugin-dev toolkit for Claude Code lists hardcoded paths as an anti-pattern. A plugin should refer to its settings file with a relative path, not one inside a particular user's home directory:

```bash
# BAD
FILE="/Users/alice/.claude/my-plugin.local.md"

# GOOD
FILE=".claude/my-plugin.local.md"
```

The same list of anti-patterns includes unquoted shell variables, so while he is in the scripts Rashid also puts double quotes around each variable he prints:

```bash
# BAD
echo $VALUE

# GOOD
echo "$VALUE"
```

Both multi-agent-swarm and ralph-loop use relative paths, such as `.claude/ralph-loop.local.md`, for their state files.